`ANTHROPIC_FOUNDRY_RESOURCE` supplies the value from which the Claude Code CLI builds its Microsoft Foundry endpoint URL. Because the URL is derived from this resource name, an incorrect name makes the URL point at a host that doesn't exist. The visible result is that requests fail with repeated connection errors on the first prompt. Running `/status` inside Claude Code shows `Microsoft Foundry` on the API provider line, together with the resource name or base URL that was configured.